During a quarterly cleanup of installed apps, a GitHub administrator named Tobias plans to uninstall the Claude GitHub App on Friday and deal with leftover settings next week. Several of his repositories still require a Claude check before merging.

That check is Claude Approvals, which reports who still has to approve a pull request, and Tobias has the order backwards. He should suspend or uninstall the Claude GitHub App, or unlink the GitHub organization, only after Approvals is turned off. If he takes any of those steps first, a required **Claude Approvals** check can block merges, and GitHub can continue to count Claude's approving reviews left on open pull requests.

So he first turns on stale-approval dismissal where GitHub requires approvals, stops requiring the check, turns Approvals off, and dismisses Claude's reviews. The uninstall comes afterward.